**`next_page` and `page` in the RBAC Group list**

`next_page` is a field in the response of `GET /v1/organizations/claude_code/managed_settings/rbac_groups`, and its value is a string or null. It holds the token for retrieving the following page. The optional query parameter `page` accepts that token on the subsequent request. The endpoint belongs to the Claude Code Managed Settings API, a beta for Claude Enterprise organizations only.

```bash
curl "https://api.anthropic.com/v1/organizations/claude_code/managed_settings/rbac_groups?page=$NEXT_PAGE" \
    -H 'anthropic-version: 2026-10-21' \
    -H 'anthropic-beta: ce-claude-code-managed-settings-2026-10-06' \
    -H "Authorization: Bearer $ANTHROPIC_API_KEY"
```

Here `$NEXT_PAGE` is the previous response's `next_page` value.